Only people trusted to run programs on developers' computers should hold the Owner role or otherwise have access to the **Desktop 3P** pages, the **Claude Code** page, or groups' policies in the Enterprise Admin Console. Several settings there can execute a command where Claude Code runs, in some cases with no prompt to the developer. In the JSON they are `hooks` and `statusLine`. On **Telemetry & updates** it is **OTLP headers helper script**. The **Connection** page has four: **Helper script**, **GCP credentials file path**, **AWS config directory** and **AWS profile name**.